**Knowing when raw video starts and when a frame arrives**

Two events matter to a Windows app that renders Zoom Video SDK frames itself: video starting or stopping, and a new frame arriving. The start is signalled by `RawData_On` in `onRawDataStatusChanged(RawDataStatus status)`; the Zoom plugin's example prints "Video stopped" for any other value. Each frame arrives as a `YUVRawDataI420*` in `onRawDataFrameReceived`.

```cpp
void onRawDataStatusChanged(RawDataStatus status) override {
    if (status == RawData_On) {
        std::cout << "Video started" << std::endl;
    } else {
        std::cout << "Video stopped" << std::endl;
    }
}
```

In that partner-built plugin, kept in Anthropic's knowledge-work-plugins GitHub repository, both callbacks are overrides in a class derived from `IZoomVideoSDKRawDataPipeDelegate`.